A Litmus login is what users sign in with when they connect Claude to their Validity data through the Validity Engage plugin, which is listed in the Claude marketplace. The listing states the prerequisite this way: "Requires an authenticated Validity account (users sign in with their Litmus login)." Anyone planning to use the plugin therefore needs a Validity account, and authenticates to it with Litmus credentials.